**Design note: why the Anthropic Java SDK is split into three artifacts**

The Anthropic Java SDK separates its Claude API logic from its HTTP transport. The split lets an application replace the default HTTP client without carrying dependencies that it doesn't use.

| Artifact | Role | What it exposes |
|---|---|---|
| `anthropic-java-core` | Core SDK logic, with no OkHttp dependency | `AnthropicClient`, `AnthropicClientAsync` and their implementation classes |
| `anthropic-java-client-okhttp` | Depends on OkHttp | `AnthropicOkHttpClient` and `AnthropicOkHttpClientAsync` |
| `anthropic-java` | No logic of its own; depends on the other two | The APIs of both |

Everything that the core artifact exposes in that list can work with any HTTP client. An application that depends on `anthropic-java` gets both halves and can build a client through `AnthropicOkHttpClient.builder()`.

Customizing OkHttp itself uses this structure in three moves:

1. Change the dependency from `anthropic-java` to `anthropic-java-core`.
2. Take the `OkHttpClient` class from `anthropic-java-client-okhttp`, place a copy in your own code, and adapt it.
3. Build an `AnthropicClientImpl`, or an `AnthropicClientAsyncImpl` for asynchronous use, on top of the adapted class.

Before taking that path, see whether the SDK's available network options already solve the problem. Some HTTP settings need no replacement client. HTTPS and SSL behavior, for instance, is configurable on the standard builder:

```java
AnthropicClient client = AnthropicOkHttpClient.builder()
    .fromEnv()
    .sslSocketFactory(yourSSLSocketFactory)
    .trustManager(yourTrustManager)
    .hostnameVerifier(yourHostnameVerifier)
    .build();
```

The three `your...` arguments stand for objects that the application supplies. Most applications are better served by omitting these calls, since the system defaults include special optimizations that modified implementations may drop.